A public library's reading-list helper is moving to Microsoft Foundry, and the developer must choose between a deployment hosted on Azure and one hosted on Anthropic. The helper has Claude read book-review pages from links, ideally trimming long pages before they consume tokens.

That trimming is dynamic filtering in the web fetch tool: Claude writes and runs code to filter fetched content before it reaches the context window, on Claude 4.6 and later models and Claude Mythos Preview. Hosting decides whether it is available.

Foundry deployments hosted on Azure support only `web_fetch_20250910`, the basic version and the only one without dynamic filtering. It also lacks response inclusion and cache bypass. On Azure hosting, the entry in `tools` is:

```python
tools=[{"type": "web_fetch_20250910", "name": "web_fetch"}]
```

Deployments hosted on Anthropic support all web fetch versions, including `web_fetch_20260209` and later, so the helper can get filtering there.